**What do I fill in when I turn on Tunnel OAuth configuration?**

*We run an MCP tunnel in Claude Enterprise, and our identity provider is only reachable internally. I was told to gather values for a connector setting called Tunnel OAuth configuration. What goes in it?*

That connector setting holds the OAuth URLs that Claude uses, so your metadata documents stay unedited. It has five fields: **Issuer**, **Authorization endpoint**, **Token endpoint**, **Registration endpoint (optional)** and **Requested scopes**.

Collect them once the authorization server has a route through the tunnel. Open the server's metadata, usually at `/.well-known/oauth-authorization-server` or `/.well-known/openid-configuration`, and take each endpoint's path from it exactly as written. If the metadata gives the token path as `/oauth/token`, your entry uses `/oauth/token` too.